The `close-management` skill in Anthropic's finance plugin, part of the knowledge-work-plugins repository on GitHub, opens with a notice about its limits. The notice reads: "This skill assists with close management workflows but does not provide financial advice. All close activities should be reviewed by qualified financial professionals." The skill's role is therefore to help with the workflow of a month-end close, while review of the activities belongs to qualified people.